The Zoom API v1 specification is the legacy entry among Zoom's two official OpenAPI specs. The OpenAPI reference of the partner-built Zoom plugin for Claude, in the anthropics/knowledge-work-plugins repository, describes it as a Swagger 2.0 file in JSON format with a deprecated status. It covers about 93 endpoints and is hosted in the github.com/zoom/api-v1 repository, separate from the github.com/zoom/api repository that holds the v2 spec.